# Reply to a colleague: please don't write `click_at` and `run_cmd` from scratch

Tomas,

Your plan for the Claude API release-testing agent lists five custom tools: shell access, file edits, notes, desktop clicks and web navigation. Anthropic already publishes a schema for each of those operations.

| Your draft | Anthropic-schema tool | What it does |
|---|---|---|
| `run_cmd` | `bash` | runs shell commands |
| `patch_file` | `text_editor` | edits files |
| `jot_note` | `memory` | manages scratchpad memory |
| `click_at` | `computer` | controls a desktop |
| `open_page` | `browser` | controls a browser |

The case for switching is that these schemas are trained-in. Claude has been optimized on thousands of successful trajectories that use those exact tool signatures. It calls them more reliably, and recovers from errors more gracefully, than it would a custom tool doing the same job. Your versions would swap out the interface Claude already expects.

You asked whether this hands the test machines over to Anthropic. It does not, because all five tools are executed by our application. Your handler design survives intact: take the tool name and the JSON arguments from the `tool_use` block in the response, carry out the operation in our code, and send the output in a `tool_result` block on the following request. A user-defined tool goes through exactly the same steps.

Keep the agent loop on the schedule as well. Claude has no way to run our code, so client-executed tools of either kind need the application to drive the exchange. Each click or command costs a round trip in which Claude asks, we execute and report, and Claude continues.

Priya